To call AWS services such as CloudWatch, SSM, Secrets Manager and CloudFormation, Anthropic's re:Invent 2025 coding agent demo uses `boto3` at version 1.28.0 or later. Handling GitHub issues, labels, comments and reactions falls to `PyGithub`, version 2.8.1 or later. For infrastructure tests the agent runs `cdk synth/test` through the `aws-cdk` CLI, installed globally from npm. Running on AWS Bedrock AgentCore, with `BedrockAgentCoreApp` and `PingStatus`, comes from `bedrock-agentcore`. These four sit beside `claude-agent-sdk` in the riv2025-long-horizon-coding-agent-demo repository.